**Listing effective spend limits**

Effective spend limits have their own endpoint, reached by adding `/effective` to the spend limits path: GET /v1/organizations/spend_limits/effective. What comes back is a page cursor of spend summaries, `BetaSpendSummariesPageCursor`. In the Anthropic TypeScript SDK the nesting of the method follows the nesting of the URL, so this beta call is `effective.list` on `client.beta.organization.spendLimits`.

```ts
// client: the SDK client; params: the request parameters
client.beta.organization.spendLimits.effective.list({ ...params })
```